**`custom_id` on batch results**

`custom_id` is the label a developer gives each request in a Message Batches API batch, and it appears again on that request's result. In the Claude Cookbook tutorial published October 8, 2024, results carried labels such as `simple-question`, `image-analysis`, `system-prompt` and `multi-turn`. Each result also had its own result type, such as `succeeded`. The label ties a response to the request that produced it. This Python code uses the Anthropic SDK's beta batch methods on an ended batch.

```python
import anthropic

client = anthropic.Anthropic()

# batch_id is the ID of a batch whose processing_status is "ended"
for result in client.beta.messages.batches.results(batch_id):
    print(f"Result for {result.custom_id}:")
    print(f"Status: {result.result.type}")
```